Finished-run sessions from scheduled deployments (agents run at set times) aren't archived by a self-hosted Claude Managed Agents server. Since each run starts a new session, they accumulate. On Kubernetes, each one keeps a 10 GiB volume unless you change `sandbox.workspace.size`. An hourly schedule at the 10 GiB size adds 240 GiB a day, and the growth continues until you free the sessions' volumes.